**Enterprise Search availability**

Enterprise Search is a Claude feature that is available only on the Team and Enterprise plans. It is not offered on Free, Pro, Max, or Ultra, so a paid plan alone is not enough. It is one of three features, with Connectors and Research, for working with your tools, your company's knowledge, and the web. Despite its name, it is not limited to the Enterprise plan, since Team qualifies too.